**Q: Database specs for Claude apps gateway on AWS?**

The AWS example stores gateway state in Amazon RDS for PostgreSQL 16 on a `db.t4g.micro` instance, with allocated storage of 20, a database named `claude_gateway` and a master user `gateway`. A DB subnet group places it in your private subnets. It has no public address, and storage is encrypted:

```bash
aws rds create-db-instance --db-instance-identifier claude-gateway-db \
  --engine postgres --engine-version "$PG_VERSION" \
  --db-instance-class db.t4g.micro \
  --allocated-storage 20 --db-name claude_gateway \
  --master-username gateway --master-user-password "$PGPASS" \
  --db-subnet-group-name claude-gateway-db \
  --db-parameter-group-name claude-gateway-db \
  --vpc-security-group-ids "$DB_SG" \
  --no-publicly-accessible --storage-encrypted
```

Here `PG_VERSION` is 16, `PGPASS` is a generated password and `DB_SG` is the database security group. The password argument shows up in the process table and audit/EDR logs, so on shared or monitored hosts use `--cli-input-json` with a `0600` file. These values come from a working example, not a supported production deployment.